**What Google Cloud handles when Claude Code runs on Agent Platform**

Two account matters sit with Google when Claude Code is connected to Google Cloud's Agent Platform, the service formerly called Vertex AI. A request for higher rate limits is made to Google Cloud support. Authentication rests on your Google Cloud credentials, and for that reason one Claude Code command isn't available in this configuration: `/logout`.